An internal helpdesk assistant that Yusuf maintains asks each connected backend every few seconds whether its list of actions has changed. Nearly every answer is identical to the last, and he would rather the backend simply spoke up when something moved.

The Model Context Protocol (MCP) offers real-time notifications for this. An MCP server, the program that provides tools and other context, can inform an MCP client, the component in the AI application that connects to it, about changes without being polled for them. That keeps clients synchronized and responsive. In protocol version 2026-07-28 the client opts in by sending a `subscriptions/listen` request.

Yusuf should slow his polling loop down instead of deleting it. Delivery is best effort only, so a notification may never arrive, and notifications do not fully replace polling.